**For interactive, personalized apps, the Claude capabilities that matter are code generation and tool use, aren't they?**

Those are valid Claude capabilities, but they are not the ones named for this purpose in the evaluation set of the Claude Cookbook's Retrieval Augmented Generation guide, published July 2, 2024. Its reference answer points to question answering and text analysis as the capabilities that enable interactive systems and personalized experiences, and it treats understanding sentiment and preferences as part of personalization. Your guess matches a mistake from the guide's recorded run: Claude 3 Haiku generated an answer about text and code generation and tool use, and the judge, Claude 3.5 Sonnet, marked it incorrect because it covered different capabilities and never mentioned sentiment or preferences.